`IZoomVideoSDKRawDataPipeDelegate` is the interface that receives raw video in the Zoom Video SDK for Linux, a C++ library. The Linux guide in the video-sdk skill of the Zoom plugin (`partner-built/zoom-plugin` in anthropics/knowledge-work-plugins) lists three methods for a subclass. It marks `onShareCursorDataReceived` as required in SDK 2.4.12, and an empty body is enough for it. The guide cautions that interface methods may be added or removed between SDK versions.

```cpp
class VideoDelegate : public IZoomVideoSDKRawDataPipeDelegate {
    virtual void onRawDataFrameReceived(YUVRawDataI420* data) override { /* handle */ }
    virtual void onRawDataStatusChanged(RawDataStatus status) override { /* handle */ }
    virtual void onShareCursorDataReceived(ZoomVideoSDKShareCursorData info) override {} // REQUIRED in 2.4.12
};
```